**I always pictured South Korea as a place where pretty much everyone is already comfortable with AI. Isn't that the market WRTN is selling into?**

Not as Anthropic's case study on WRTN described it. It reported a significant divide in South Korean AI adoption. At one end were hyper-advanced users who spent hundreds of dollars a week, chatting with AI characters for hours through open-source clients and their own API keys. At the other end, many people, particularly those over 40, were unfamiliar with AI. Djay Lee, CPO and co-founder of WRTN, the Claude-powered consumer AI aggregator, said: "There's a big gap between early adopters who are really into this technology and the masses who don't know how to use it properly. We focus on bridging that gap."